Meridian Connector for Xero, a plugin in the Claude marketplace, lists tools for invoices, credit notes and payments. Three concern invoices, three concern credit notes and one concerns payments:

```
create-invoice
approve-invoice
download-invoice-pdf
create-credit-note
approve-credit-note
allocate-credit-note
create-payment
```

Both invoices and credit notes have a create tool and a separate approve tool in this group.